**Where the meeting details sit in a Zoom webhook body**

To read a meeting's topic, host or start time from a Zoom webhook, look two levels down, in `payload.object`. In the sample given by the partner-built Zoom plugin's meeting-lifecycle example, that object carries `id`, `uuid`, `host_id`, `topic`, `type`, `start_time`, `duration` and `timezone`. Its sibling under `payload` is `account_id`, and beside `payload` at the top are `event` and `event_ts`. The sample is for the `meeting.started` event, and the example's handler reads the topic this way:

```javascript
console.log(`Meeting started: ${payload.object.topic}`);
```